Changing the typeface that the Claude app's interface uses is done from Settings. Open Settings > Appearance, or Settings > General if the app shows the older Settings layout, and look for the font control there. For example, a person who prefers OpenDyslexic or Atkinson Hyperlegible Next selects it from that control, which is called Interface font.